The test summary for a retailer's Claude-based chat assistant reads "33% faster than baseline." The support manager asks how long a shopper will actually wait, and the summary can't say.

Eval reports for Claude apps include side-channel metrics, meaning measurements such as latency, cost and output tokens taken alongside the quality score. These should appear as absolute numbers first and only then as relative changes. The first line takes a form like "19.8 s/turn, $0.031/call, 480 output tokens," and "33% faster than baseline" follows it.

The ordering matters because the absolute value is what gets felt in production. A percentage alone hides whether the wait is 2 s or 20 s. With 19.8 seconds per turn stated up front, the manager can judge whether shoppers will tolerate it, whatever the improvement over the old version.